Noor is writing a dice tool for Claude and has left herself a comment: dice need at least two faces, no fractions, and one die if nobody says how many. A comment tells the caller nothing, and she wants those rules to reach it.

In the MCP TypeScript SDK, also usable from plain JavaScript, they go in the tool's `inputSchema`. This is an object of `zod` fields, passed to `registerTool`, that tells the client each input's type, range and default. Anthropic's quickstart "Build your first MCP server for Claude" writes it this way for `roll_dice`, with `z` imported from `zod`:

```js
inputSchema: {
  sides: z.number().int().min(2).max(100).describe('Number of sides per die (2-100)'),
  count: z.number().int().min(1).max(10).default(1).describe('How many dice to roll (1-10)'),
},
```

The client learns that `sides` is a whole number from 2 to 100. It also learns that `count` is optional, ranges from 1 to 10 and defaults to 1.